Two cofounders of a recipe app are arguing. One wants Claude to plan its own steps and call tools to turn users' messy notes into clean recipes. The other thinks one call would do. Neither has tried anything yet.

On Claude Platform they have three options: a single request (one Messages API request, one answer), a workflow (several requests in an order their code sets), and an agent (Claude picks its own steps). The way to settle it is to begin with the simplest, the single request, and test it. They write down what a good recipe looks like, run real user notes through one request, and grade the results. They move to a workflow only if that test shows the single request falls short, and to an agent only if testing shows the workflow falls short too.